`compaction_nothing_to_summarize` is the 400 error that Claude API on-demand compaction (beta `compact-2026-09-04`) returns when `messages` contains no `user` or `assistant` content, an empty list being one example. Include at least one message of either role. A second 400, `compaction_block_misplaced`, concerns the signed `compaction` block that holds the summary: messages it summarized still sit in front of it. Remove them so that the block comes first in `messages`.